**Why a self-hosted Claude Managed Agents server ends up calling itself**

You export `ANTHROPIC_BASE_URL=http://127.0.0.1:8400` and the server API key for the `ant` CLI, then run `docker compose up` in that same terminal. Compose passes the values along, and the self-hosted Claude Managed Agents server now calls itself rather than the Claude API. One remedy is to keep Compose commands in a separate terminal. When one shell does everything, start every `docker compose` command with `env -u ANTHROPIC_BASE_URL -u ANTHROPIC_API_KEY -u ANTHROPIC_AUTH_TOKEN`.